Calling subagents as tools is a pattern Anthropic suggests for subagents that a team keeps: the main agent invokes them and continues holding the conversation with the user. Anthropic recommends a full handoff, where the subagent takes over the conversation, only when the subagent needs to talk to the user directly. The tool pattern lets a team define a shared response schema, have the main agent verify conclusions against real data, and trim the input to any final synthesis step. Anthropic's October 2026 article calls it a good first step because subagents need no rewrite and it yields a task-completion eval baseline.